The Clerq MCP, a patent retrieval and analysis plugin in the Claude marketplace, provides five tools. Its listing names them in this order:

- `find_similar_patents`
- `get_patentability_triage`
- `get_patents`
- `natural_language_patent_search`
- `start_patentability_triage`

Two of the five names end in `patentability_triage`, one beginning with `start_` and the other with `get_`.